"AI Fluency: Framework and foundations" is the course that gives the full breakdown of the AI Fluency Framework, along with many practical exercises. It is separate from AI Fluency for Students on Claude Academy, whose lesson on the 4D Framework (Delegation, Description, Discernment and Diligence) is only an introduction and points learners to the fuller course.